**Two Sessions on Claude Whiteboards Compared: Planning and Retros**

Anthropic's November 2026 announcement of Claude Whiteboards, a beta feature for brainstorming with a team and Claude on one shared board, describes two kinds of session. They differ in what people put in and in what Claude can produce.

**Planning.** This session begins with speech. Someone talks through a messy plan out loud, and Claude can arrange it as a timeline that carries owners and dates.

**Retro.** A retro, or retrospective, begins with notes, which everyone adds to the board. Claude can then group those notes by theme and draft action items for each person.

| | Planning | Retro |
|---|---|---|
| Input | A messy plan talked through out loud | Notes added by everyone |
| How Claude can organize it | As a timeline | By theme |
| What ties it to people | Owners, with dates | Drafts of each person's action items |

Both outputs link work to individuals. The timeline does so by listing owners, and the retro does so through action items drafted person by person.

Claude Whiteboards also has a gesture for narrowing a question. Dragging a box around one part of the board is how a user asks Claude about that part, such as one group of themed notes after a retro has been sorted.